Lindiwe, a systems administrator, reorganized her home directory last week. Today Claude Code shows `Can't save conversation to <folder>`, with a real path in place of `<folder>`, near the end of a long troubleshooting session that she wants to keep.

Order matters here. Before she exits, she runs `/export`, which keeps a copy of the conversation. The shorter message `Can't save this conversation` calls for the same step. Then she inspects the folder path that the message shows. If a file blocks that path, she moves the file. If a broken symlink blocks it, meaning a link whose target can't be reached, she repairs the symlink. In her case a link left from the reorganization points at a directory that she had moved, so she repairs it.